**I've always treated -32002 as "resource not found" in my MCP client. Is that still correct?**

Only partly. Earlier versions of the Model Context Protocol (MCP) used `-32002` for a missing resource, but in specification version 2026-07-28 servers MUST report a resource that does not exist with the JSON-RPC error code `-32602` (Invalid Params). A client that checks only for `-32002` will miss the not-found errors from servers that follow this version.

Don't drop the old code, though. For backwards compatibility, clients SHOULD also accept `-32002` as a resource-not-found error. In practice your client should recognize both `-32602` and `-32002` as meaning that the requested resource was not found.